**Worked example: a research question and its follow-up in CoCounsel Legal**

A CoCounsel Legal subscriber asks Claude to research how California courts have treated non-compete agreements for executive employees since 2020. The `cocounsel-legal:deep-research` skill, which runs Westlaw Deep Research, governs how Claude presents each part of the exchange.

While the research is in progress, Claude displays the `research_plan`, the set of research steps. The skill asks for a markdown unordered list in which every item has its own line beginning with '- ', with a blank line above and below the list. With placeholder wording, the layout looks like this:

```
Text before the list.

- First step of the plan
- Second step of the plan

Text after the list.
```

The stated purpose is that the steps display with clear visual separation and the list renders cleanly.

When the report is ready, its content is in the `answer_text` field. The skill has Claude paste it verbatim, which rules out edits, additions, removals and restructuring. A blockquoted source excerpt stays a blockquote, and the markdown, HTML anchors, inline anchor citations and horizontal rules all remain in place, since the skill describes every one of these elements as intentional.

The subscriber then asks how Texas law differs on executive non-competes for the same period. Because this is a follow-up on the same topic, the skill tells Claude to use `follow_up_deep_research` with the same `conversation_id`, the identifier of the California session, rather than starting a fresh research session.